**Q: How do I check whether my MCP servers are connected in Claude Code, and what their tools are costing me in tokens?**

Two commands cover it:

```
/mcp
/context all
```

`/mcp` shows the connection status of each MCP server (the servers that link Claude to external services and tools). `/context all` shows how many tokens each loaded MCP tool uses.

If a remote server drops, Claude Code reconnects to it automatically. You can also disconnect servers that you aren't actively using, and the token figures from `/context all` help you decide which ones to drop.